**One key template, reused in the wrong place**

An infrastructure engineer at a parcel-tracking company wrote a template that creates bare encryption keys, with no tags or labels. A key from it gets rejected as soon as she tries to connect it to Claude Platform.

Customer-managed encryption keys (CMEK) require the key to carry the Anthropic organization ID, which ties the key to that organization. Depending on the key management service (KMS), the ID goes in a key policy condition, a label, or a tag, and the setup page for each KMS shows where. A key without the ID fails Anthropic's check on clicking **Verify**; on Claude Enterprise the button is **Add**. She needs to add the ID and click **Verify** again. Claude Platform on AWS is the exception: there the key policy names the customer's AWS account instead of the organization ID.